# Questions and answers on running Skills Cookbook cells

These answers follow `skills/CLAUDE.md`, the Claude Code guide for the Skills Cookbook in `anthropics/claude-cookbooks`, whose notebooks generate documents with Claude's Skills.

**Why should file creation cells carry a timing note?**
Making a file takes longer than a typical API call, so users may think the cell is frozen. The guide tells authors to set clear timing expectations before such cells, for example by saying that Excel generation typically takes 1-2 minutes and that the cell shows [*] while running. It also asks for simple, focused examples.

**Does a download replace a file that already exists?**
Yes, by default. The `download_all_files()` helper overwrites, and the download summary displays `[overwritten]` when a file was already there. Setting `overwrite=False` stops the replacement.

**What should be checked when the API returns an error?**
Start with the SDK: `anthropic.__version__` should be `2.0.0` or later.

```bash
python -c "import anthropic; print(f'SDK Version: {anthropic.__version__}')"
```

Then verify that beta headers travel per-request, as in the guide's pattern:

```python
response = client.beta.messages.create(
    betas=["code-execution-2025-08-25", "files-api-2025-04-14", "skills-2025-10-02"],
    ...
)
```

Make sure that the request includes the code_execution tool. After that, `print(response)` reveals the response structure, and `response.stop_reason` is the place to look for error details.